**Letting the tunnel stack provision its own credentials**

Copying a tunnel token by hand and uploading a CA certificate yourself are both avoidable when deploying MCP tunnels, a research preview feature of Claude Platform. The stack in your network can obtain short-lived API tokens through your identity provider, retrieve the tunnel token from the Tunnels API, then create a CA certificate and register it. Workload Identity Federation makes this possible, and the resulting mode, the recommended one, is called programmatic access.